It is Sunday night, and Hana, a middle school geography teacher, has an AI-drafted reading packet that looks polished. She is about to print thirty copies but wonders what she is still responsible for before students see it.

Claude Academy's AI Fluency for Educators course answers this with Diligence, the fourth D of its 4D framework, after Delegation, Description and Discernment. In Lesson 4, Diligence when creating learning materials covers four things: protecting sensitive data, verifying accuracy, checking for bias, and being transparent about AI's role. For her packet, Hana would verify the facts and figures herself, read the examples for bias, and be open about the part AI played in drafting it. Each material in the lesson's exercise ends with a final check. For a slide deck, that check includes documenting how AI contributed.